**My `.ssh` is a junction into a `dotfiles` folder. Will srt's Windows profile grant miss the real keys?**

No, the exclusion follows the link. Anthropic Sandbox Runtime (srt), in its Windows (alpha) profile read grant, never grants through a junction or symbolic link and never writes on one. When an excluded name such as `.ssh` or `.config` is itself a link, its target, provided it lies inside the profile, is excluded in its place, or becomes a directory in which only the right children are excluded. The grant records it at its real location. Links are resolved from the links themselves, one at a time, and only while they remain on the machine's drives. One that leads to a network share is reported and not followed.